On a whiteboard at a grocery-delivery company sit four things that need to manage its Claude Console organization, and the tech lead has to assign a credential to each. The choices are a Console Admin API key, which is a stored secret owned by the organization, and a token with the `org:admin` scope, which is short-lived and acts as a person or a service account.

| What makes the calls | Credential |
| --- | --- |
| Deployment job whose platform has an identity provider | `org:admin` token |
| Scheduled script on a machine with no identity provider | Console Admin API key |
| Purchased tool that accepts only a key | Console Admin API key |
| Engineer working at a terminal | `org:admin` token |

For automated jobs, the deciding question is whether the platform has an identity provider. If it does, use the token. If it has none, use the key.